**Forgetting the sort order on an `updated_at` filter**

Sending `updated_at.gte` to `GET /v1/compliance/apps/sessions/remote` while leaving the default sort in place produces a 400 from the Claude Compliance API, as does narrowing an activity poll by anything other than `organization_ids[]`. A Claude Enterprise integration therefore can't poll activity for one user or project through a filter. Plan the polling frequency with care too, since activity-ordered requests have a separate rate limit. All `updated_at.*` filters require `order_by=updated_at`.